**Avoiding data loss when Claude Code cleans up a non-git worktree**

Two kinds of data can vanish during worktree cleanup in Claude Code. Uncommitted edits in a working copy outside any git checkout, an SVN checkout for example, are invisible to Claude Code, since git is its only means of finding changes. Files on a disk mounted within the directory are also at risk, as `rm -rf` removes them along with everything else. The place to test for both conditions is your `WorktreeRemove` hook, ahead of the step that deletes the directory.